A Claude notification might still reach a member's phone, desktop app, or browser shortly after an administrator gets a 200 for signing them out. Push-notification registrations are removed asynchronously, typically inside a minute but occasionally later, and the status code doesn't vouch for that removal. Nor does it confirm the other added step, which erases the record of browsers allowed to skip Claude's two-step verification so that they prompt for it again. Both steps belong to the Claude Enterprise Admin API's beta member sign-out request, `POST /v1/organizations/users/{user_id}/sign_out`.